**Forwarding options when a launcher runs its own Claude Code**

Every option and every environment variable that reaches a corporate launcher has to be handed on to the launcher's own copy of Claude Code. When that copy is a different release from the one Claude Desktop on 3P passed, Claude Desktop holds the first message until it confirms that usage analytics are off and that `--settings` and `--managed-settings` arrived. A failed check ends the process. The user then gets a card, with details naming the failed check, titled `Your organization's launcher started a different Claude Code version`.